Each connect dialog for Claude Tag's federated agent access, the feature that lets Claude prove its identity with a short-lived signed token, places the new connection in a bundle. The admin either chooses an existing bundle or creates one in that dialog. Once the system is connected, the admin chooses where the connection applies, and it applies wherever its bundle does.